`GET /api/v2/pages/{id}/children` is deprecated in the Confluence Cloud v2 API, and it returns child pages only. The confluence-api skill in Anthropic's claude-tag-plugins repository points to `GET /api/v2/pages/{id}/direct-children` in its place. That replacement returns direct children of any type, including pages, whiteboards, databases and folders. Both endpoints take `cursor`, `limit` and `sort`.